**I've hunted through the admin settings for a switch that turns plugins on in Cowork and can't find one. Am I missing it?**

There isn't one to find. On Team and Enterprise plans, plugins come included with Claude Cowork and follow the same admin toggle as Cowork itself: **Enable for your organization**, in Organization settings > Cowork. No separate setting manages plugin access within Cowork. If what you're after is control over which specific plugins people see and use, owners can create a plugin marketplace to distribute curated plugins across the organization.